A developer building a grocery price assistant on the Claude API has defined a tool that fetches live prices, with the description "Gets prices." Shoppers ask what eggs cost today, and the tool goes unused.

The place to fix this is the `description` field of the tool definition. In Claude API tool use, Claude relies heavily on that text to understand when and how to use a tool, so it should be detailed. It should state when to call the tool as well as what the tool does, and each input property should have a description too.

```json
{
  "name": "get_current_price",
  "description": "Look up the current shelf price of a grocery item. Call this when the user asks about current prices.",
  "input_schema": {
    "type": "object",
    "properties": {
      "item": {
        "type": "string",
        "description": "Grocery item name, e.g., eggs"
      }
    },
    "required": ["item"]
  }
}
```